A loop that manages its own message history still needs a way out. When your code edits the state of the beta Claude SDK tool runner, do so only under a condition, leaving it alone on turns with no tool calls so the runner can exit. As a hard cap, give the runner an iteration limit. In TypeScript, with `getWeatherTool` defined elsewhere:

```typescript
const runner = client.beta.messages.toolRunner({
  model: "claude-opus-5-6",
  max_tokens: 1024,
  max_iterations: 10,
  tools: [getWeatherTool],
  messages: [{ role: "user", content: "What's the weather like in Paris?" }]
});
```

That limit is `max_iterations` in TypeScript and Python, `MaxIterations` in Go, `.maxIterations()` in Java, and `maxIterations` in PHP and C#.